**Finding sessions after an organization blocks Remote Control**

Look in your archived sessions at claude.ai/code for any Claude Code session that lost Remote Control, the link from web or mobile to your machine, because organization policy changed while it was connected. Whether anything is still running locally tells you how it began. A session that is still working, only without remote access, was started through `/remote-control`, `claude --remote-control`, or auto-connect. A process that stopped, archived everything it served, and exited was a `claude remote-control` server.